Azure MCP Server is a plugin listed in the Claude marketplace on claude.com. Its listing describes it in one line: it "Provides Model Context Protocol (MCP) integration and tooling for Azure." The listing page carries an "Add to Claude" link, which opens in a new tab, so the plugin can be added to Claude from there.